# How to link an AWS account to your Anthropic organization

Suppose your security team is approved for Anthropic's Cyber Verification Program and calls Claude from AWS. To have the program apply there, you create a linked cloud account: proof to Anthropic that you administer the AWS account. The work goes through the Verification Portal, where organizations request Anthropic's programs.

Before you begin, contact your Anthropic account team if the account already has zero data retention (ZDR) or a data retention exemption, or if you offer end customers ZDR. Only Anthropic can unlink an account.

Linking proceeds in three stages:

1. **Identify the account.** Enter the account's ID in the Verification Portal.
2. **Grant verification access.** An admin of the account runs a short setup in your cloud. Anthropic gets read access, which differs by cloud and which you can remove later.
3. **Verify.** The portal checks the result, and a successful link shows as Linked.

The linked AWS account now covers two platforms in that account, namely Amazon Bedrock and Claude Platform on AWS. If you set up Claude Platform on AWS only after linking, open the account on the **Linked accounts** page and click **Refresh**, which verifies the account again and links its new Claude Platform organization to yours.

For the Cyber Verification Program, turn on access levels under **Access on linked accounts** on the program's page.

An AWS account is one of three linkable kinds, alongside a Google Cloud project and an Azure subscription, each with its own set of covered platforms. If your aim is Enterprise Frontier Safeguards or ZDR on Amazon Bedrock, start the link from AWS instead.